**Sequence: the stages of the legal-clinic setup interview**

The cold-start-interview skill, part of the legal-clinic plugin in Anthropic's claude-for-legal repository, gives Claude an ordered procedure for setting up a law school clinic with its supervising professor. After an opening look at the clinic's configuration file, the stages run in this order.

1. **Part 0.** The interview opens with three checks in sequence: first whether the user is the supervising attorney, then the ethical preconditions, then which integrations are available.

2. **Seed documents.** The professor provides the material that describes how the clinic works: the clinic handbook, filing guides, local court rules, the intake form or forms, and one scrubbed example file.

3. **The key decision.** The professor chooses a supervision style from three options, which are a formal review queue, configurable flags, and lighter-touch supervision.

4. **Migration.** A completed configuration may be sitting in the plugin's cache. If a populated file with no `[PLACEHOLDER]` markers exists at the first path below but not at the second, Claude is told to copy it to the second path and show the user what was migrated.

```
~/.claude/plugins/cache/claude-for-legal/legal-clinic/*/CLAUDE.md
~/.claude/plugins/config/claude-for-legal/legal-clinic/CLAUDE.md
```

5. **Writing and confirming.** Claude writes the clinic's CLAUDE.md at the config path and shows the professor the supervision choice and the practice-area templates for confirmation.

6. **Preview.** The procedure ends with an offer to preview `/legal-clinic:ramp`, the command students use to onboard.